A script that asks for a Claude Enterprise group's members with `limit=100` and stops as soon as a page comes back short can miss people. Anyone who is not currently a member of one of the enterprise's organizations is left out of the results, which can shrink a page even though `has_more` still reads `true`. Check `has_more` to decide whether to continue paging through the Admin API's `GET /v1/organizations/rbac_groups/{rbac_group_id}/members`.